`web_search_20250305` is the basic version of Claude's web search tool. A Messages API request uses it by placing a tool object in the `tools` array, with that version as the `type` and `web_search` as the `name`. This Python SDK call gives `claude-opus-5-6` the tool and caps it at five searches through the optional `max_uses` parameter:

```python
client = anthropic.Anthropic()

response = client.messages.create(
    model="claude-opus-5-6",
    max_tokens=4096,
    messages=[{"role": "user", "content": "What's the weather in NYC?"}],
    tools=[{"type": "web_search_20250305", "name": "web_search", "max_uses": 5}],
)
print(response)
```